The `compaction` stop reason appears in the Claude Messages API when threshold compaction (the beta `compact_20260112` edit, which summarizes older context at a token threshold) runs with `pause_after_compaction` enabled. The API returns a message with this stop reason after generating the `compaction` block, the content block that holds the summary. Such a response contains only that block.